A drone-mapping firm has a hand-written script for survey reports: one stage inspects each field, a second compares neighbours, a third merges the results. Customers wait in the chat until the script finishes, and every new report type means another script.

Dynamic workflows in Claude Managed Agents (beta) move that code off the developer's desk. The agent itself writes the workflow, a program that runs many agents in phases and combines what they return. The server then carries it out in the background as a workflow run. While the run goes on, the agent is free to keep working or to end its turn.

```python
multiagent={"type": "multiagent_20261001", "workflows": {"type": "enabled"}}
```

A `system` prompt line tells the agent when to start a run. Each agent in a run uses tokens, so the session needs a budget. Amazon Bedrock doesn't accept this type.